Priya leads platform engineering at a logistics firm. Her developers like handing coding work to Claude Code, but she wants that work to happen on machines her company runs, not on someone else's. She asks whether that is possible at all.

It became possible on Aug 6, 2026, when Anthropic announced self-hosted environments for Claude Code in public beta. A self-hosted environment lets an organization run Claude Code sessions on its own compute, inside its own network, instead of on Anthropic's infrastructure. For Priya, this means the sessions would run on infrastructure her company owns. At announcement, the beta covered Team and Enterprise plans, was off by default, and was not available to organizations using zero data retention. Setup begins by opening Manage self-hosted environments in admin settings.